Clicking **Link profile** in Anthropic's Verification Portal ties a company's organization to the applicant's user profile at the vendor. It comes after signing in from the vendor's link and before the application. With the link made, the applicant opens **Enterprise Frontier Safeguards** (EFS, in beta) from the programs on offer, starts the application and follows the prompts. If the form asks how the company is applying, the answer is **From a platform's link**, because the portal calls a vendor a platform or partner.